# Which agreement covers what: a map of the terms behind the Claude buttons

Four legal documents come up when an application adds the Claude sign-in button or the Claude Linked billing button. They answer two separate questions, and it helps to keep those questions apart.

## On what basis is the service provided?

Both buttons are part of Claude Platform OAuth. It is a Beta Service, meaning prerelease software, and two things govern its provision:

- The developer's own agreement with Anthropic. The Commercial Terms of Service (https://www.anthropic.com/legal/commercial-terms) are one example of such an agreement.
- The Service Specific Terms (https://www.anthropic.com/legal/service-specific-terms).

Beta status has practical effects as well. Endpoints, parameters and behavior may be altered while the beta runs, and the service might not be suitable for production use.

## How may the Claude name and logo be used?

Here the answer depends on the button.

| Button | Example label | Terms for the name and logo |
|---|---|---|
| Sign-in | Sign in with Claude | Linked Identity Terms, https://www.anthropic.com/legal/linked-identity-terms |
| Linked billing | Link your Claude organization | Linked Billing Beta Terms, https://www.anthropic.com/legal/linked-billing-terms |

## Applying the map

Consider a note-taking app that offers only sign-in with Claude. Its developer looks to the agreement with Anthropic and the Service Specific Terms for the service itself, and to the Linked Identity Terms for showing the Claude name and logo on the button.

If that app later adds a Linked billing button, the first pair of documents still describes how Claude Platform OAuth is provided. The new reading is the Linked Billing Beta Terms, since those are the terms that say how the name and logo may be used on the "Link your Claude organization" button.